**Is `"decision": "block"` still the right output for PreToolUse?**

*My Claude Code hooks have returned `{"decision": "block", "reason": "..."}` for ages. A colleague says that's outdated. Is it?*

Your colleague is right. For `PreToolUse` hooks, the top-level `decision` and `reason` fields are deprecated, and the replacements go inside `hookSpecificOutput`. `decision: "approve"` becomes `permissionDecision: "allow"`, `decision: "block"` becomes `permissionDecision: "deny"`, and `reason` becomes `permissionDecisionReason`. Your blocking output turns into:

```json
{
  "hookSpecificOutput": {
    "hookEventName": "PreToolUse",
    "permissionDecision": "deny",
    "permissionDecisionReason": "My reason here"
  }
}
```

This deprecation is stated for `PreToolUse`; other hooks use a top-level `decision` field.